**Q: Minimum server specs for a Zoom Meeting SDK Linux bot? OS, CPU, toolchain.**

The `meeting-sdk/linux` skill of the partner-built Zoom plugin for Claude gives four system requirements for the Zoom Meeting SDK for Linux, the C++ library used to build headless meeting bots. The operating system should be Ubuntu 22+, CentOS 8/9 or Oracle Linux 8. The architecture is x86_64. The compiler is gcc/g++ with C++11 support, and the build tool is cmake 3.16+. An x86_64 machine running Ubuntu 22 or later with cmake 3.16 or later and a C++11-capable g++ therefore meets the list. The skill names no other architecture or distribution in its requirements.